**No webhook fires when a workflow run changes**

A webhook endpoint is not called for a workflow run's start, phase, or end events in the Claude Managed Agents beta, because run events are not webhook triggers. To follow a run, the server's background execution of an agent-written multi-agent program, a client has two places to look. It can read the session's event stream, the same stream as the primary thread's, or it can list the session's events. Both return the `workflow_run.*` events.